**Which Voyage model runs by default in Python**

If Python code asks Voyage AI for embeddings without naming a model, `voyage-2` is used. The other option recommended in the Claude Cookbooks embeddings guide from Anthropic is `voyage-code-2`. Only the list of texts lacks a default value, since `input_type` and `truncation` both fall back to `None`. All four parameters belong to the `embed` method of `voyageai.Client`:

```python
voyageai.Client.embed(texts : List[str], model : str = "voyage-2", input_type : Optional[str] = None, truncation : Optional[bool] = None)
```